**The image changes, the forwarded variables stay the same**

A team runs Claude Managed Agents (beta) with one self-hosted sandbox per session and now needs custom tools, or memory sync settings other than the defaults. The set of `ANTHROPIC_*` variables that their spawn script passes in can stay as it is. No credential has to be added for the SDK client either, since the worker signs in with the secret attached to the claimed work item. What they replace is this line of the image:

```dockerfile
ENTRYPOINT ["ant", "beta:worker", "run"]
```

The new entrypoint is an SDK program that builds an `EnvironmentWorker` and calls `handle_item()` in Python, `handleItem()` in TypeScript, or `HandleItem()` in Go.